A quality lead compares an AI model's ratings with her team's, finds several mismatches, and wonders whether to treat them all as machine errors. Prosper Global met the same question when 20 real cases from CARM, its community feedback mechanism, were graded for severity by Claude, which agreed with the original human grades about 75% of the time. "The most useful part was the disagreements," said Nayid Orozco, AI Solutions and Delivery Manager. Some traced to genuine ambiguity in the rubric, and a few prompted the team to look again at whether the human grade was right. He said the test gave a baseline for automated grading and "worked as an audit of our own consistency." The team gained confidence to continue because the divergences were "explainable and instructive, not random."